The helper function in a freight-tracking assistant appends a friendly sentence, "Here is what the lookup found," whenever it hands shipment rows back to Claude. Its author is now letting Claude run those lookups from a script and wants to know whether the helper can stay.

It needs to change. With programmatic tool calling on the Claude API, Claude's code calls your tools from a code execution container (tool version `code_execution_20260120` or later) and pauses until you answer. The user message that answers pending programmatic calls may hold `tool_result` blocks and nothing else, so a `text` block has no place in it. A `tool_result` block is the reply to one `tool_use` request, matched by ID. Strip the sentence and send:

```json
{
  "role": "user",
  "content": [
    {
      "type": "tool_result",
      "tool_use_id": "toolu_def456",
      "content": "[{\"shipment\": \"S1\", \"days_late\": 2}]"
    }
  ]
}
```